**Where does AI help a tiny startup the most, per Anthropic's playbook?**

Three areas get singled out in "The founder's playbook: Building an AI-native startup" as places where AI helps a startup function like a much larger organization. The first is research, which Anthropic likens to an "on-call expert for every domain." The second is agentic coding, in which a founder describes what to build in plain language and directs AI to produce the codebase; the playbook calls it "the engineer who's always available, never blocked." The third is automating workflows for key business operations, described as an "on-demand, automated ops team."